**Q: A coworker told me LiteParse is the open-source one and works best on simple, mostly-text PDFs. Did she get that right?**

She did. LiteParse is the open-source parser offered by the makers of LlamaParse. The LlamaParse listing in the Claude marketplace says it works well for text-heavy PDFs that have straightforward single-column layouts and contain no tables, charts, or scanned pages to interpret.

Those conditions are the reverse of the cases the listing highlights for LlamaParse, which include multi-column layouts, embedded visuals, and low-quality scans. LiteParse also appears in the tool list of the LlamaParse plugin for Claude, through a tool named `parseWithLiteParse`.